**Plugin hooks in Claude Desktop SSH sessions**

Plugin hooks don't always carry over to an SSH session, which is a Claude Desktop session that works on a remote machine over SSH. Claude Desktop copies a plugin to the remote machine, and it can omit the plugin's hooks from that copy. Hooks that were omitted don't run in SSH sessions. Windows is one example of a trigger: Desktop leaves the hooks out when either your own computer or the remote machine runs Windows. If your organization counts on a hook to block actions, ask your administrator to define that hook on the remote machine.